# Choosing a layout for a slash command in a Claude Code plugin

A slash command is a command that the user invokes by name, such as `/example-command`. The example-plugin in the anthropics/claude-plugins-official GitHub repository shows two places where a plugin can define one:

```
skills/example-command/SKILL.md
commands/example-command.md
```

**If the plugin is new,** use the first pattern. The example-plugin tells authors of new plugins to prefer the `skills/<name>/SKILL.md` directory format, and it labels `commands/*.md` a legacy format.

**If the concern is how each layout loads,** the plugin's note on the two formats answers it: "Both are loaded identically — the only difference is file layout."

**If a model of the legacy layout is needed,** read `plugins/example-plugin/commands/example-command.md`. It is an example command in the `commands/*.md` layout, written to demonstrate slash command structure and the options available in frontmatter, the block of fields at the top of the file.

Two details in that file are useful to study. The first is the `description` field, which supplies the short description that appears in /help:

```yaml
description: An example slash command that demonstrates command frontmatter options (legacy format)
```

The second is the `$ARGUMENTS` placeholder, which the Markdown body uses to refer to the arguments that the user passed when invoking the command. The body contains the line `The user invoked this command with: $ARGUMENTS`, and the file gives two sample invocations:

```
/example-command my-argument
/example-command arg1 arg2
```